A developer building a settings screen for a TypeScript Agent SDK app has a helper that labels MCP server configurations by their `type` string. A teammate hands him an object whose `type` is `"claudeai-proxy"`, and he has been treating it as `any`.

The SDK has a named type for it, `McpClaudeAIProxyServerConfig`:

```typescript
type McpClaudeAIProxyServerConfig = {
  type: "claudeai-proxy";
  url: string;
  id: string;
};
```

All three fields are required: the literal `type`, a `url` string and an `id` string. The shape differs from `McpHttpServerConfig` and `McpSSEServerConfig`, which have a `url` but no `id`, and which accept optional `headers`, `timeout` and `alwaysLoad` fields. The `McpServerConfig` union has four members (stdio, SSE, HTTP and the in-process SDK config) and doesn't list the proxy type, so his helper names it separately.